A yacht-charter listing tool is getting a new pricing plan: the vendor absorbs short caption rewrites, and brokers pay for full brochures. The team assumes this takes two accounts per broker, since "who pays" seems fixed at signup.

Linked billing, in beta on the Claude API, makes the payer a choice on each request. The operator (the vendor running the app) keeps naming the broker's user profile in the `anthropic-user-profile-id` header. For a brochure, it sends `billing_policy` as `{"type": "billing_policy", "bill_to": "user_profile"}` along with the `user-profiles-billing-2026-10-01` beta header, and the broker pays. For a caption, it leaves `billing_policy` out and pays itself.

One exception would sink this plan. If Anthropic has limited the vendor's organization to billing customers, the vendor must bill the broker, and operator-paid requests are refused with `linked_billing_required`.